Kenji installs a weather-data plugin, and it prompts him for an API key, marking the field as sensitive. He works on a Linux desktop and a MacBook and wonders whether the key is kept the same way on both.

It isn't. In Claude Desktop on third-party (3P), a plugin can ask the user for a value that it marks as sensitive, such as an API key. These are secret plugin settings, and a value entered in **Code** goes to Claude Code's own credential store. On Linux, and on Windows by default, that store is an unencrypted file. On macOS it is the login keychain, or that file if the keychain rejects the write. Entered in **Code**, Kenji's key therefore sits unencrypted on the Linux desktop, and on the MacBook it normally goes to the login keychain.